**Q: Our Java backend saves each Claude reply as a `Message` object. Product now wants the text to appear while it's being generated. Does switching to streaming mean rewriting the save logic?**

Probably not much of it. The Anthropic Java SDK includes a helper called `MessageAccumulator`, in the package `com.anthropic.helpers`, for applications that need both incremental output and the complete reply. As your code processes the stream's events, the accumulator records them. When the stream has finished, it hands back a `Message` similar to the one that the non-streaming API would have returned.

Your display code can therefore react to each event as it arrives, and your save logic still receives a `Message` at the end. The import is:

```java
import com.anthropic.helpers.MessageAccumulator;
```

The helper works with synchronous and asynchronous streams alike.